A team running a long code-migration agent drafts a system prompt paragraph that tells Claude to check its saved notes first and to log progress often. With the memory tool on the Claude API, which gives Claude persistent files under `/memories`, that paragraph is unnecessary. The request only needs the tool entry, shown here in Python:

```python
tools=[{"type": "memory_20250818", "name": "memory"}]
```

Whenever the tool is present in `tools`, the API automatically adds a memory protocol to the system prompt. It opens with "IMPORTANT: ALWAYS VIEW YOUR MEMORY DIRECTORY BEFORE DOING ANYTHING ELSE." It then directs Claude to use the `view` command to check for earlier progress and to record status, progress and thoughts while working. The closing part, "ASSUME INTERRUPTION", warns that the context window might be reset at any moment and that unrecorded progress could be lost.